During code review at a company that makes bedtime-story apps, a Go newcomer admits to being stuck. The request that should deliver Claude's story gradually returns an object, and it isn't obvious how to pull anything out of it or how to clean it up afterwards.

That object is a stream, returned by `client.Messages.NewStreaming` in the Claude API Go SDK, and it is read one event at a time. The pattern puts `defer stream.Close()` immediately after the call that creates the stream. A `for stream.Next()` loop then advances through the events, and `stream.Current()` returns the one that the loop has reached.

```go
stream := client.Messages.NewStreaming(ctx, params)
defer stream.Close()

for stream.Next() {
    event := stream.Current()
    _ = event // handle the event here
}
if err := stream.Err(); err != nil {
    log.Fatal(err)
}
```

In this code `params` is an `anthropic.MessageNewParams` naming a model such as `"claude-opus-5-6"`.